`tool_definition` is the `type` of the object that carries a whole tool inside a message in the Claude API beta `inline-tools-2026-09-15`. It is the `tool` value of a `tool_addition` block, which goes in an appended `role: "system"` message. Its `definition` field holds the complete `tools` entry: name, description and `input_schema`. The same shape introduces a new tool or updates a same-name tool whose description or schema changed.

```json
{
  "role": "system",
  "content": [
    {
      "type": "tool_addition",
      "tool": {
        "type": "tool_definition",
        "definition": {
          "name": "get_forecast",
          "description": "Return the weather forecast for a city.",
          "input_schema": {
            "type": "object",
            "properties": {"city": {"type": "string"}},
            "required": ["city"]
          }
        }
      }
    }
  ]
}
```